How pharmaceutical companies and research institutions are using Claude to transform their R&D (research and development) operations is the topic of an Anthropic webinar that can be watched on demand. Speakers come from Anthropic as well as from companies in the life sciences industry. The webinar's title is "Claude for Life Sciences: Accelerating Discovery from Hypothesis to Breakthrough."